**Learning a run's planned stages up front**

The stages that a workflow declares, called phases, are announced as soon as a Claude Managed Agents (beta) agent starts a workflow run, an execution of a program it wrote. Each stage comes with an `id`, a `name`, and a `description`. Code should accept an empty list and `null` descriptions, though the `phases` key itself is never missing. The run's ID, name, and description come in the same event, `workflow_run.created`, which is also the signal to treat the run as open.